Asked which signing authorities are still needed, a developer at a freight-rail scheduling firm checked the one running production deployment and reported a single value. A paused standby deployment and a second one on the same cluster went unexamined.

Before a certificate authority (CA) on a Claude Enterprise MCP tunnel is revoked, the in-use list must cover every install of that tunnel. Print the CA fingerprint for each, including stopped installs and any that share a cluster or host.

* **Helm:** use each install's own name and cluster context.
* **Docker Compose:** use each install's own deployment directory. An added host uses its first host's CA.

An omission is costly, since requests fail immediately on an install whose CA gets revoked. A proxy can also use an old CA that the command doesn't print. Research preview tunnels follow this only on release 3.0.0 or later.